At month end, an accountant supporting a partner program has to reconcile what was sold, what was charged, what was invoiced and what is owed to partners. He asks whether the EULER plugin for Claude reaches the money side of the program. Its Claude marketplace listing names five tools for deals and finances:

- `get_search_deals`
- `manage_deals`
- `charges_lookup`
- `company_invoices`
- `commissions`

Two of them concern deals, one named for searching and one for managing. The other three are named for charges, company invoices and commissions. They sit among EULER's 24 tools, and they match the listing's claim that EULER gives instant actions and answers on deals and commissions without a dashboard. The listing identifies each tool by name and gives no further detail on how it is called.